A business owner who finished closing a month last week should not have to sit through the full close again just to get tax materials. For such a month, Claude is told only to verify it, which means confirming that the reconciliation stands and that nothing was posted after the close, and then to continue. This instruction against repeating a finished close belongs to the `tax-prep` skill of Anthropic's small-business plugin.